The HIPAA configuration is one of the compliance configurations under which MCP tunnels in claude.ai aren't available. An MCP tunnel lets a Claude Enterprise organization add a private Model Context Protocol (MCP) server as a custom connector. The compliance restriction stands alongside two other conditions: the organization must be on the Enterprise plan, and it must have received tunnel access from Anthropic. HIPAA is an example of such a configuration, not a complete list.